`toolResultMessage` in the TypeScript loop below is the message of tool results taken from the Claude API's beta tool runner. It is requested with `generateToolResponse()` only when `message.stop_reason === "tool_use"` and is `null` on other turns. The test `typeof toolResultMessage.content !== "string"` comes before iterating over blocks. Each block whose type is `"tool_result"` can then be edited, here with `cache_control` for prompt caching.

```typescript
for await (const message of runner) {
  const toolResultMessage =
    message.stop_reason === "tool_use" ? await runner.generateToolResponse() : null;

  if (toolResultMessage && typeof toolResultMessage.content !== "string") {
    for (const block of toolResultMessage.content) {
      if (block.type === "tool_result") {
        block.cache_control = { type: "ephemeral" };
      }
    }
  }
}
```